A counter that adds one for each idle event marked `refusal` can overstate how many turns were declined in Claude Managed Agents. The reason is that a later `session.status_idle` event can restate a refusal from earlier in the session rather than announce a fresh one. This repetition is possible in sessions that use async tools, and the rules for it are the script and thread rules for async tools. Keep it in mind before sending an alert or retrying on every such event.